Get Plugin Version, the Plugins API endpoint that returns one version of a Plugin for Claude Enterprise organizations, can be called with curl. The Plugin ID and the version go in the URL, and two headers carry the API version and the key.

```bash
curl https://api.anthropic.com/v1/organizations/plugins/$PLUGIN_ID/versions/$VERSION \
    -H 'anthropic-version: 2026-10-21' \
    -H "Authorization: Bearer $ANTHROPIC_API_KEY"
```

`$PLUGIN_ID` is an ID prefixed `plugin_`, and `$VERSION` is an ID prefixed `pluginver_` or the word `latest`.